**Where do I choose which browser Claude uses in Cowork?**

Open the Claude desktop app and go to Settings > Cowork. That is where you pick the browser Claude uses. Anthropic gave this location in its changelog entry "Claude gets its own browser in Cowork", which announced that Cowork has a built-in browser of its own. That browser opens in the side panel when a task needs a website, and it lets Claude check pages and fill forms without borrowing your Chrome browser. Both the built-in browser and the Settings > Cowork choice are in the desktop app.